Sofia, a systems researcher, compares ways to keep Claude Code apart from her main machine and asks which one puts the most distance between the agent and the host. She is willing to do considerable setup.

A dedicated virtual machine provides the strongest separation among Claude Code's isolation options. It has its own kernel and, in cloud or microVM deployments, its own virtualized hardware. Sofia can use a cloud instance, a local hypervisor, or a microVM such as Firecracker. The VM isolates a full operating system, does not require Docker, and takes high setup effort. Claude Code's file tools, MCP servers, and hooks all run inside it. Two limits remain: a session that can reach the network can leak data Claude can read, and prompts and the files Claude reads still go to the Anthropic API or the configured provider.